Engineers at a logistics company told their administrator, Amara, that commands Claude ran in the Code tab could no longer use the SSH and cloud logins saved on their laptops. The company runs Claude Desktop as a third-party (3P) deployment, and Claude Code's own settings turn on the sandbox.

Claude Desktop v18.57950.2 (2026-12-09) explains the symptom. In 3P deployments, it changed sandboxed commands in the Code tab: where Claude Code's own settings turn on the sandbox, those commands can no longer read saved SSH and cloud logins.

To keep that access, Amara sets two values in Claude Code's managed settings:

- `sandbox.credentials.preset` to `"none"`
- `parentSettingsBehavior` to `"merge"`

The release note named both settings together, so she should set the pair.